Checking the skill is the last step of building a personal benchmark in the Claude Academy course "AI Fluency for Scientists" (beta). After Claude saves the benchmark as a skill, look at it and confirm that all five inputs, the material Claude works on, are written out in full. If any input is only described, ask Claude to write it out and save the skill again.